Suppose a user asks Claude to move ten emails through the Microsoft 365 connector and one of them carries a blocked Microsoft Purview label. The connector refuses the entire move, and the same holds for an action on a thread. The refusal applies to replying, forwarding, moving, changing, sending, and deleting, for emails and drafts alike, and also when a label can't be determined. This comes from sensitivity label blocking, in beta on Enterprise plans.